The HTTP handler for `session.status_run_started` webhooks has a narrow job in a self-hosted Claude Managed Agents setup: verify the delivery, start the work-queue drain in the background, and acknowledge. It should never `await` the drain inline, since the session run being serviced lasts longer than the webhook delivery timeout. The background mechanism is `asyncio.create_task` in Python, a detached promise in TypeScript, and a goroutine off `context.Background()` in Go. Whatever the language, the process has to stay alive until the drain completes, even though the response has already been sent.